A crossword-clue generator went through Anthropic's review so that puzzle publishers could pay for its Claude usage from their own organizations. The verdict was negative. The developer fixed the logo, saved, and has been refreshing the page for a week, expecting a second look.

That second look won't come on its own. The app uses Linked billing, part of Claude Platform OAuth (a beta), where customers link their organizations so an app can bill Claude API usage to them. Once the status in the Claude Console reads **Not approved**, the developer can't publish the app again, and saving an edit doesn't start another review. The way to ask for one is to contact Anthropic support at https://support.claude.com/en/articles/9015913-how-to-get-support. Until then, test users keep their connections, and the developer can still add and remove people on the **Test users** list.